Guessing what a Claude Enterprise MCP tunnel runs is risky, because migration steps differ by starting point and the wrong ones can cut it off. The question comes up whenever the tunnel's release is no longer among the supported ones or a later release is needed. The answer is read from the banners, the **Beta** badge, the **Beta token** and the **Connect tokens** section on the tunnel's page, which is reached through **Organization settings > Tunnels** at https://claude.ai/admin-settings/tunnels.